**Comparison: call-list and lead-triage**

Two skills in Anthropic's Small Business plugin deal with ranking leads, and they divide the work.

| | `lead-triage` | `call-list` |
|---|---|---|
| Right for | An owner who wants leads scored or ranked with no calendar blocks | "call list," "who am I calling today," "top five to call today," "block time for calls" |
| Scoring | Owns the HubSpot field list, the four-dimension model, the note-body urgency fetch, the flat-score guard and the enrichment leg | Runs the `lead-triage` workflow and is told not to rebuild any of it |
| Ranking | Produces the ranking, and reports when scores are flat | Selects the top `--n` leads from it |

After the scoring run, `call-list` adds its own step: it pulls the last 3 emails per contact from Mail for each surviving lead and uses them for talking points.

Selection rules also belong to `call-list`. The `--n` argument is the number of leads to surface, and the skill takes exactly that many whenever they exist, whatever the pipeline size. Ties go to leads with unanswered inbound signals. Flat scores change the presentation: the skill shows the CRM-fact ladder order from `lead-triage` and states that it is doing so.

At the end, `call-list` points to other parts of the plugin. It gives one line on what was built and no more than three next-step offers, leaving out anything the owner declined earlier in the session. The usual first offer is "write this outreach" (`outreach-composer`), for leads that need email instead of a call. The other two are "fill my funnel" (`/grow-pipeline`) and "update the CRM" (`crm-autopilot`).